**I'd like the tunnel pods to restart only if the new certificate is valid. Can that be one chained command in Kubernetes?**

Joining the check and the restart with `&&` does that. For a Claude Enterprise MCP tunnel on Helm with a setup-created CA:

```bash
kubectl -n mcp-tunnel get secret mcp-tunnel -o jsonpath='{.data.ca\.crt}' | base64 -d > ca.crt
kubectl -n mcp-tunnel get secret mcp-tunnel -o jsonpath='{.data.tls\.crt}' | base64 -d |
  openssl verify -no-CApath -no-CAstore -CAfile ca.crt &&
  kubectl -n mcp-tunnel rollout restart deployment/mcp-tunnel &&
  kubectl -n mcp-tunnel rollout status deployment/mcp-tunnel
```

The first line pulls the CA out of the `mcp-tunnel` Secret and overwrites any `ca.crt` in your current directory. If you supplied your own CA, skip that line and work from the directory holding the new `ca.crt`. Without `OK`, revoke nothing.